`cannot_remove_last_member` is an error in Anthropic's organization Users API with HTTP status 400. It means that the user is the organization's only member, and the fix is to add another member before removing this one. The error's `details` field holds a `CannotRemoveLastMemberErrorDetails` object, which contains the same error code:

```
error_code: "cannot_remove_last_member"
details: CannotRemoveLastMemberErrorDetails
  error_code: "cannot_remove_last_member"
```